# Prompt review: asking Claude for a sales deal prep artifact

A rep has connected the team's CRM (customer relationship management system) to Claude and drafts this request:

```text
Find deals like mine and make me a summary.
```

**Describe the deal.** The draft says nothing about the current opportunity. A good prompt states details such as industry, company size, deal value, the product of interest and the buyer's concerns.

**Say what to learn.** The prompt should name the questions that similar deals can answer: how long they take, what price they usually close at, which issues come up, and which reps have handled them.

**Set a design bar.** Cues like "top-tier design" and "industry-leading aesthetic" push Claude toward stronger execution than its default output when it builds the artifact, the brief the rep will scan before the call.

The revised prompt:

```text
I'm working on a healthcare deal - mid-market, around 180 employees,
about $60K. They're interested in our patient engagement platform but
worried about integration into their current system and how long
implementation takes.

Pull similar healthcare deals we've closed in the last year or two.
Show how long they take, what we usually close at, typical issues,
and which reps have done deals like this.

Create an artifact I can scan before my next call. It should follow
top-tier design standards with an industry-leading aesthetic.
```

**Be equally specific in follow-ups.** When asking Claude to turn patterns from comparable wins into talking points, give a count and a tone, for example 5-6 points phrased the way the rep would actually say them rather than as formal scripts.